**Q: At my company "customer" means different things depending on who's talking. I assume the data-context-extractor skill treats sorting that out as a priority?**

Yes. Entity disambiguation, or pinning down what each such word refers to, is the core question that the data-context-extractor skill marks as "Critical". This skill from the Data Analyst plugin in anthropics/knowledge-work-plugins has Claude ask: "When people here say 'user' or 'customer', what exactly do they mean? Are there different types?" In the answer, Claude is told to listen for multiple entity types, such as user vs account vs organization. It also listens for how those types relate to one another (1:1, 1:many or many:many) and which ID fields link them together.